A designer-developer working on a Windows debate-practice app wants four interface touches: a muted-microphone icon, a highlight around whoever is talking, a prompt when the moderator wants someone to speak up, and a small bouncing volume meter.

Each one maps to a callback of `IZoomVideoSDKDelegate`, the event interface of the Zoom Video SDK for Windows, as documented in the Zoom plugin for Claude (anthropics/knowledge-work-plugins). `onUserAudioStatusChanged` fires on mute and unmute, so it drives the icon. `onUserActiveAudioChanged` fires when the active speaker changes, so it drives the highlight. `onHostAskUnmute()` fires when the host asks the user to unmute. The meter uses the callback below, whose level is in the range 0-9:

```cpp
void onAudioLevelChanged(unsigned int level, bool bAudioSharing,
                         IZoomVideoSDKUser* pUser) override {
    // Called when audio level changes (range 0-9)
}
```

He scales his meter to that 0-9 range.